Eight translations of one long manual, requested from the Claude API in the same instant, are all billed at full price even though the prompts begin identically. Each request is still writing the prompt cache while the others look for it, because an entry can't be read until the first response starts to stream. Holding seven back until the first token of the leading request arrives (its full answer isn't needed) lets them read that entry. This staggering is the fix for concurrent-request timing in fan-out workloads.